A user can have normal access to a document and still find that Claude will not read it in Excel, PowerPoint, Word, or Outlook. This happens when the organization has listed the document's Microsoft Purview label as one that Claude's add-ins must not work with. The feature behind it is sensitivity label blocking, offered on Enterprise plans for people signed in with a Claude organization account. Because not every file or surface is covered, an organization should keep its own access controls in place rather than rely on label blocking as a substitute.